**Q:** Go developer here. How do I point a setting at one particular built-in tool in Claude Managed Agents, and is `Type` required on each entry?

**A:** Use the toolset's config array. In Claude Managed Agents (beta), `agent_toolset_20260401` accepts `configs`, spelled `Configs` in the Go and C# SDKs, to disable specific tools or override their settings. Each entry is identified by `name` (`Name` in Go and C#), which holds a built-in tool name such as `bash` or `web_fetch`. The `type` field (`Type` in Go and C#) is optional and takes the same value as the name. As JSON:

```json
{
  "type": "agent_toolset_20260401",
  "configs": [
    { "name": "web_search", "type": "web_search", "enabled": false }
  ]
}
```

The entry is equally valid without `type`.